A developer at a staffing agency is building a people-search tool. Recruiters want results they can read at a glance, while a nightly script needs the same results as data. She would rather not write two tools.

The Python MCP Server Implementation Guide, a reference file of the mcp-builder skill in Anthropic's anthropics/skills repository, recommends supporting multiple output formats for flexibility. A string enum lists the choices, and the Pydantic model that validates the tool's input exposes them as a `response_format` field:

```python
from enum import Enum

class ResponseFormat(str, Enum):
    '''Output format for tool responses.'''
    MARKDOWN = "markdown"
    JSON = "json"

class UserSearchInput(BaseModel):
    query: str = Field(..., description="Search query")
    response_format: ResponseFormat = Field(
        default=ResponseFormat.MARKDOWN,
        description="Output format: 'markdown' for human-readable or 'json' for machine-readable"
    )
```

Recruiters get Markdown by default. The script passes `json` to receive machine-readable output.